**Data retention as a condition of model access on the Claude API**

An API key that works for one Claude model can be refused for another because of retention settings. Some models require 30-day data retention. An organization with a legacy zero data retention arrangement (Legacy ZDR) that doesn't cover the requested model receives a 400 `invalid_request_error` with this text:

```text
In order to access this model, your organization or workspace must have data retention enabled.
```

Claude Mythos models report the condition differently, as a 404 `not_found_error`. That status is ambiguous, since it also appears when the organization has no access to the model. The order of steps therefore matters for Mythos: have your account team confirm access first, and turn on retention only afterward.

Retention is enabled per workspace. Calling the model from a workspace with 30-day retention enabled satisfies the requirement. The setting is not specific to one model, however. It applies to the requests that the workspace sends to every model, including models that would not have required it.

An organization that prefers to stay on zero data retention has three routes:

1. Enterprise Frontier Safeguards, available if the organization qualifies for it.
2. For Claude Opus 5.6, a check on whether the organization can become eligible under Legacy ZDR.
3. A switch to a model with no retention requirement, for example Claude Opus 5.5.

The first two routes depend on qualification or eligibility. The third is a change in which model the application calls.